**Q: What do I actually write in the first message if I want Claude to make a course handout from my notes?**

Describe the kind of materials you want Claude to create, using your handwritten notes and course objectives as the basis. Say who you are, what you have, and what the finished product should look like. A math professor converting integration notes can write:

```
I'm a math professor converting my handwritten integration notes into professional course materials. I have:

- Handwritten notes with equations
- A typed outline of topics

Craft a professional-looking LaTeX document, resembling a published textbook page with colored boxes and precise equations, then convert it to PDF.
```

This prompt names the format (LaTeX), the look (a published textbook page), specific features (colored boxes, precise equations) and the final step (conversion to PDF).